**Q: I typed "draw my theory of change" into Claude and got static boxes. Nothing to click. What went wrong?**

The wording is the likely cause. A plain "draw my theory of change" tends to make Claude produce a static diagram of boxes without stress-testing the logic that connects them. The phrase that changes the result is "where are the weak links." Including it directs Claude's attention to the arrows between boxes, and you get clickable arrows with an assumption under each one. Try again in chat with a sentence or two about who your program serves, what it does and what outcome it targets, then ask Claude to show the theory of change and end with "Where are the weak links?"